A Python script for a pet shelter reads an animal's breed from intake notes and crashes in `json.loads` on the odd reply. Structured outputs on the Claude API takes the schema in `output_config`, but the output might not match unless `stop_reason` is `end_turn`. On models later than Claude 5.5, a mismatch can show up as `schema_enforcement_failed`. Branch before parsing:

```python
import json
import anthropic

client = anthropic.Anthropic()

response = client.messages.create(
    model="claude-opus-5-6",
    max_tokens=1024,
    messages=[
        {
            "role": "user",
            "content": "Extract the breed: Milo is a friendly beagle.",
        }
    ],
    output_config={
        "format": {
            "type": "json_schema",
            "schema": {
                "type": "object",
                "properties": {"breed": {"type": "string"}},
                "required": ["breed"],
                "additionalProperties": False,
            },
        }
    },
)

if response.stop_reason == "end_turn":
    texts = [block.text for block in response.content if block.type == "text"]
    print(json.loads(texts[-1])["breed"])
else:
    print(f"No usable output: {response.stop_reason}")
```

The `end_turn` branch gathers the `text` blocks from `response.content` and parses the last one, `texts[-1]`. The other branch reports the stop reason as no usable output.